# How to limit an allowed host to one surface or tool in Claude Desktop

`allowedEgressHosts` is the Claude Desktop managed setting that lists allowed hosts; its older name is `coworkEgressAllowedHosts`. Version 20.3155.1 (2026-12-24) let an entry be an object as well as a plain host, which makes it possible to allow a host for only part of the app.

1. **Write the object.** Give it a `host` and at least one limit. The limit is either `surfaces`, with the values `claude` and `code`, or `tools`, with the value `WebFetch`.
2. **Use the package shortcut inside an object.** The same release added `$packageManagers`, which stands for GitHub and common package sites. Put it in an object's `host` field. Written as a plain entry, it has a side effect: the built-in browser is then also limited to the sites on the list.
3. **Decide what happens to everything else.** When the list holds nothing but objects, the rest counts as unset. To keep the rest blocked, the way an empty list blocks it, add the entry `"none.invalid"`.
4. **Deploy the change.** From v20.3155.1, a newly added host works without an app restart.

For example, an administrator who wants package sites available only in Code creates one object whose `host` is `$packageManagers` and whose `surfaces` limit is `code`, then adds `"none.invalid"` beside it so that the rest stays blocked.

Check device versions first. Releases older than v20.3155.1 skip both object entries and `$packageManagers`.